**Fewer connector users on paper than in practice**

A drop in the number of distinct connector users around November 20, 2026 did not have to mean that people had stopped using connectors. Where the new session rule for Chat and Cowork unified had reached a chat, some of its users could be omitted. The fields at risk were `managed_auth_distinct_user_count` and `individual_auth_distinct_user_count` in the Claude Enterprise Analytics API's Get Connector Usage endpoint. Other counts from the skill, plugin, and connector usage endpoints could move in either direction.